**Worked example: an analyst's session with the ClickHouse connector for Claude**

Consider an analyst who has joined a team that keeps its data in ClickHouse Cloud and who has added the ClickHouse connector to Claude. The session below is illustrative, and it pairs each request with the tools whose names fit it.

1. The analyst asks which organizations and services are available. The connector supports browsing both. Its organization tools are `get_organizations` and `get_organization_details`, and its service tools are `get_services_list` and `get_service_details`.

2. Next comes a request to see how the data is arranged. Databases and table schemas can be browsed too, and the matching tools are `list_databases` and `list_tables`.

3. With a table identified, the analyst asks an analytical question, such as how many rows fall into each category of a column. The connector answers this kind of question by running SQL against the data, and its query tool is `run_select_query`.

4. The analyst notices a wrong value in the results and wonders whether a query can correct it. It cannot, because the SQL queries that the connector runs are read-only.

5. Before closing, the analyst asks about the team's ClickHouse Cloud spending. Reviewing billing costs is one of the connector's listed abilities, and it includes `get_organization_cost` among its tools.

At each step the analyst writes in ordinary language, since the connector's browsing, querying and billing review all take place through natural conversation.